# Team style guide: `multiagent` settings in our TypeScript services

These rules cover agents we create on Claude Managed Agents (beta) with the TypeScript SDK. They assume the `multiagent_20261001` type, which Amazon Bedrock does not accept.

**Rule 1. Start with no delegation when the job is small.** An agent that is simple, single-step, or answers one question at a time without fan-out gets neither a roster (`subagents.predefined_agents`) nor dynamic workflows. Two neighbouring cases differ. A question-answering agent that hands a question's reading to copies of itself gets a roster with workflows disabled. A team of helpers or specialists that someone has asked for gets workflows enabled.

**Rule 2. Enable workflows in the create call.** Dynamic workflows let the agent write a program that runs many agents in phases on the server. Here `systemPrompt` is a string that says when to start a run:

```typescript
const agent = await client.beta.agents.create({
  name: "Contract Reviewer",
  model: "claude-opus-5-6",
  system: systemPrompt,
  tools: [{
    type: "agent_toolset_20260401",
    default_config: { permission_policy: { type: "auto" } },
    configs: [{ name: "web_fetch", enabled: false }, { name: "web_search", enabled: false }],
  }],
  multiagent: { type: "multiagent_20261001", workflows: { type: "enabled" } },
});
```

**Rule 3. To keep a workflow to agents we created, list them and disable inline agents together.** Replace the `multiagent` value above with this one, where `ourAgents` holds entries in the same forms the roster uses:

```typescript
multiagent: {
  type: "multiagent_20261001",
  workflows: {
    type: "enabled",
    predefined_agents: ourAgents,
    inline_agents: { type: "disabled" },
  },
},
```

Check that `ourAgents` contains at least one agent before sending, since an empty list turns the request into a 400.

**Rule 4. Budget every session that has workflows on.** Each agent in a run uses tokens. Budget amounts are in cents, so $5 is written "500".